Midway through a turn, the primary thread of a Claude Managed Agents session can ask another model for a plan or a course correction. The ability comes from how the agent was configured, so a developer who looks for a tool definition to add is looking in the wrong place. The agent needs `"advisor": {"type": "enabled", "model": ...}` in its `multiagent` block, where `model` identifies the model to consult. This beta feature is called the advisor.